**Q: I installed Claude Code with Homebrew's `claude-code` cask, so I thought I was on the newest build. My admin says it may be too old for Enterprise Admin Console management. How?**

Homebrew's `claude-code` cask uses Claude Code's `stable` release channel, which runs about a week behind the `latest` channel. The apt, dnf, and apk install commands in Claude Code's docs use `stable` as well.

For a Claude Desktop third-party (3P) organization, following console settings takes Claude Code 2.1.336 or later, and in-app Google, Workforce Identity, and Entra ID sign-in need a later version. Switch to `latest` unless `stable` has already reached the version your organization needs. If it has, you can stay on `stable`.